A quality manager at a machine shop has just installed the Claude for Manufacturing plugin from the anthropics/claude-plugins-official repository and wonders what happens before it can help with real work. The first thing to run is the plugin's `onboarding` skill, which sets the plugin up for one plant on its first run.

Onboarding asks which systems the plant uses for orders and invoicing (ERP), design (CAD), maintenance (CMMS) and documents. It tests the four supported connectors: Microsoft 365, Oracle NetSuite, Infor M3 and Autodesk Fusion. It then takes a bulk drop of the plant's own documents, so that it asks only what those documents leave unanswered. After that it profiles the folder where the plant's exports land and runs a time interview that includes a check for clock skew between systems. She can start it by saying "set us up."